A procurement manager at a bank gets a request from the deals group to buy a financial research tool. The bank already has a commitment with Anthropic, and he wonders whether the new purchase can count against it.

The tool is Hebbia, a financial services AI platform powered by Claude, and it is available through the Claude Marketplace. An organization that has an existing Anthropic commitment can apply that commitment to Hebbia there. The condition is that the commitment already exists, which is true for his bank. As a next step, Hebbia's Claude Marketplace page offers a "Request to buy" option and says, "Contact our team to find the right path for your organization."